A data engineer wants his coding assistant to run test suites and build scripts without stopping every minute, but he still wants to hear about it the moment it reaches for something it wasn't given. Claude Code handles this with its sandboxed bash tool, which Anthropic introduced on October 8, 2025. The bash tool is how Claude runs commands, and Claude Code wraps it in Anthropic's sandbox runtime, a research preview that restricts which directories and network hosts a process can use. Inside the limits the user sets, commands are safer by default and need fewer permission prompts, so Claude can run more autonomously. If Claude tries to access something outside the sandbox, the user is notified immediately and can choose whether or not to allow it.